A quality manager receives a root cause report and asks a simple question: which statements came straight from plant records, and which did an earlier step figure out? He can't weigh the conclusion until he knows.

The handoff contracts in the Claude for Manufacturing plugin (GitHub repository anthropics/claude-plugins-official) are built so that the answer survives from step to step. A contract is the shape one skill, the producer, emits and another, the consumer, reads. For example, `ncr-writeup` emits the `ncr.md` shape and `root-cause-capa` consumes it. The contract rules say a consumer is entitled to know which of its inputs were read and which were inferred, because it has to say so in its own output. To make that possible, anything the producer worked out arrives labeled with the file, page, record or prior job it came from.